A product lead, Oksana, is drafting a slide that promises how much quicker her team's research assistant will answer once it stops reprocessing the same large report on every query. The relevant feature is prompt caching in the Claude API: a block marked with `"cache_control": {"type": "ephemeral"}` is stored on the first call and read from the cache on later ones.

Two numbers are worth knowing before she commits to a figure. The Claude Cookbook tutorial published August 14, 2024 describes a call that reads from an existing cache as 2-10x faster. Its own single-turn measurement came in just under that range, at 1.9x: with `claude-sonnet-4-5` and the roughly 187,000-token Pride and Prejudice, the cache read took 3.66s against 6.86s uncached. Prompt caching only affects input processing time, not response generation. Oksana asks her team to time their own requests before filling in the slide.